**How to plan your own retry for a refused Claude API request**

When a Claude model refuses (declines) a request, one option is to write the recovery logic yourself. The Claude Platform example "Retrying a refused request on another model" shows this pattern in three steps.

1. **Detect the refusal in your code.** Your application inspects the response and recognizes that the request was declined. The "Refusal responses" reference describes the fields of a refusal and the point at which it arrives. Check it too if your requests involve batches, threads, compaction or Managed Agents, because it covers how a refusal shows in each of them.

2. **Send the request to a second model.** Choose that model from the "Fallback models" reference, which lists the ones that can take over a refused request along with the request changes to make when they do.

3. **Keep the conversation on the second model.** After the retry, later turns go to the model that took over.

One request change concerns fast mode, which a request turns on with `speed: "fast"`. To run your retry at standard speed, delete `speed` from the request. Leave it in only if you have fast mode on the fallback model, and include any beta that it needs.

Two cloud platforms add a rule. On Claude Models on Google Cloud (Google managed), leave out the `fast-mode-2026-02-01` beta, since a standard-speed request that carries it returns a 400 error. On Microsoft Foundry, fast mode has its own model IDs, so name a deployment of a different model, without `-fast`.